**After I deny a spend limit increase request through the Claude API, do I just get an empty success response? I'm deciding whether to parse the body at all.**

The body isn't empty. The Deny Spend Limit Increase Request endpoint returns a `SpendLimitIncreaseRequest` object that describes the request. It has these ten fields:

- `type`, which is `"spend_limit_increase_request"`
- `id`
- `actor`
- `created_at`
- `period`
- `resolution`
- `resolved_at`
- `resolved_by`
- `spend_summary`
- `status`

Four of them can be `null`: `resolution`, `resolved_at`, `resolved_by` and `spend_summary`. Parsing the response gives you the request's `status`, the person who submitted it in `actor`, and the person who approved or denied it in `resolved_by`.